`forceLoginOrgUUID` is a Claude Code sign-in key in a computer's managed settings, and it isn't a security boundary, since its check runs on the developer's computer. It doesn't look at the organization behind a saved Claude Console key or an Anthropic profile. Both of those keep working on the Anthropic API unless you also require the organization sign-in. Under the same condition, a saved Claude Console key works at an `ANTHROPIC_BASE_URL` of the developer's choosing.